Out of habit, Gabriel opens a new Claude Code session whenever he wants a different effort level, because he learned that changing it mid-conversation forces an uncached re-read of everything. He works on a Claude subscription with Opus 5.5.

His workaround is unnecessary there. On Fable 5.1 and later, Opus 5.5 and later, Sonnet 5.5 and later, and Haiku 5.5, an effort change keeps the prompt cache (the reusable processing of earlier turns) by default when he authenticates with an API key or a Claude subscription. Claude Code applies the new level without asking.

Two conditions remove that benefit. If he sets `CLAUDE_CODE_DISABLE_EXPERIMENTAL_BETAS`, or if an organization has a HIPAA configuration, the request after an effort change has no cache hits. On most other models, an effort change also means a full uncached read.